**Our security team already lives in its own monitoring tools. Do we have to log in somewhere separate to keep an eye on Claude, or can it come to us?**

It can come to you. Security and compliance platforms have built integrations on top of the Claude Compliance API, the interface through which an organization's Claude data is made available for monitoring. Once you connect a supported platform, Claude activity flows into the same dashboards and workflows your team uses for every other application. Check your eligibility first: the Claude Compliance API is available to Claude Enterprise plans and to Claude Platform customers. The data you can reach differs between those two products, and conversation content is not available for Claude Platform.